`ContainerParams.ID` stays unset on the first Agent Skills request in the Anthropic Go SDK, which fills in only `Skills`. It is added on a follow-up such as "Add a fourth slide". That second request repeats the same `Skills` and the same non-beta `CodeExecutionTool20260521Param` tool, and its `Messages` grows by `response.ToParam()` and the new user message.

```go
next := anthropic.MessageNewParams{
    Model:     "claude-opus-5-6",
    MaxTokens: 16000,
    Container: anthropic.MessageCreateParamsContainerUnion{
        OfContainers: &anthropic.ContainerParams{Skills: skills},
    },
    Tools: []anthropic.ToolUnionParam{
        {OfCodeExecutionTool20260521: &anthropic.CodeExecutionTool20260521Param{}},
    },
    Messages: []anthropic.MessageParam{
        anthropic.NewUserMessage(anthropic.NewTextBlock("Create a 3-slide presentation on X")),
        response.ToParam(),
        anthropic.NewUserMessage(anthropic.NewTextBlock("Add a fourth slide")),
    },
}
if response.Container.ID != "" {
    next.Container.OfContainers.ID = anthropic.String(response.Container.ID)
}
```